**Q: The token is meant for Anthropic, so shouldn't my Entra app registration's identifier URI be `https://api.anthropic.com`?**

No, most tenants can't register that URI. Microsoft Entra ID limits `https://` identifier URIs to domains that your own tenant has verified. For the app registration that represents the Claude API audience in Workload Identity Federation (the exchange of an Entra token for an Anthropic access token), use the `api://<APP_ID>` format, where `<APP_ID>` is the registration's client ID. Entra accepts that format everywhere.

With the ID stored in `APP_ID`, this Azure CLI command sets the URI and also requests v2.0 tokens:

```bash
az ad app update --id "$APP_ID" \
  --identifier-uris "api://$APP_ID" \
  --set api.requestedAccessTokenVersion=2
```